Tomás manages a sales team and wants his internal deal tracker to post "contract signed" notes in Zoom chat under the name of the rep who closed the deal. His engineer asks which login method and which request will make that happen.

According to the team-chat skill of the partner-built Zoom plugin in Anthropic's knowledge-work-plugins repository, this is a job for Zoom's Team Chat API, the user-level option. It uses User OAuth (authorization code), the auth model to pick when messages or actions should appear as a user. The typical endpoint for sending a message as the user is:

```
POST /v2/chat/users/me/messages
```

The call needs a user token with the right scopes, meaning the permissions attached to that token. One typical scope the skill lists is `chat_message:write`.